# Least-privilege scopes in a Zoom Marketplace app

An OAuth scope is a named permission that an app requests, such as the right to read meetings. The Marketplace Publishing & ISV Guide, part of the partner-built Zoom plugin in Anthropic's knowledge-work-plugins GitHub repository, advises asking only for the minimal scopes that a Zoom App Marketplace app needs. It sets a narrow request beside an overly broad one:

```javascript
// Good - specific scopes
const scopes = [
  'meeting:read',
  'meeting:write',
  'user:read'
];

// Bad - overly broad
const scopes = [
  'account:read:admin',
  'account:write:admin'
];
```

Each scope also needs a clear, user-facing description in the Marketplace. Three examples show the register that the guide has in mind: `meeting:read` is described as "View your meetings", `meeting:write` as "Create and update meetings on your behalf", and `recording:read` as "Access your meeting recordings".

These descriptions are the first item on the guide's pre-submission checklist, which asks that all required scopes have one. Other listing items sit beside it: a privacy policy URL that is valid and accessible, a valid terms of service URL, a configured support email or URL, a clear and accurate app description, and screenshots that show the app's actual functionality.

Scope choice also affects the outcome of review. Excessive scopes head the guide's list of six common rejection reasons, followed by missing deauthorization handling, a broken OAuth flow, poor error messages, privacy policy issues and non-functional features.